One closing task drops away and another stays when the certificate authority (CA) of a Claude Enterprise MCP tunnel has already been revoked. There is no old CA to revoke at the end. Any setup token used by the procedure must nevertheless be revoked by an Owner, and Helm installs must have their `tunnel-setup` Secret deleted. A leaked connect token takes priority, so its new token is deployed before anything else. These adjustments, listed as "If the CA was revoked", sit on top of whichever procedure matches what you supplied.